**Before writing office-file know-how from scratch**

A youth soccer league's admin tool has to hand coaches a season budget in Excel, a parents' night deck in PowerPoint, a welcome letter in Word and a fixture list as a PDF. The developer has started drafting long instructions for Claude on how to handle each format.

Anthropic already provides pre-built Agent Skills for common document tasks in exactly these four formats: PowerPoint, Excel, Word and PDF. A Skill is a package of instructions, metadata and optional resources that Claude uses automatically when relevant. The pre-built ones are available on claude.ai, the Claude API and some cloud platforms. With the Messages API, the developer lists each wanted Skill's `type` and `skill_id` in `container.skills` and includes the code execution tool, whose container the Skills run in. League volunteers can also use the pre-built Skills on claude.ai.